Padding, margins and widths are to appear in a developer handoff as exact measurements, while colors, typography and spacing appear as design token references. Alongside them go the responsive breakpoints with their behavior, and the variants and states of components. These four items form the visual specifications defined by `design-handoff`, a skill in the design plugin that Anthropic publishes in the anthropics/knowledge-work-plugins repository on GitHub.